**Q: Our AI pilot has one overall accuracy score and we can't tell why it drops. Did the Carta Healthcare team have advice on this?**

They did, in Anthropic's April 8, 2026 article about Lighthouse, Carta Healthcare's Claude-based platform for extracting clinical registry data. Software Engineering Manager Matthew Mazzanti said: "Build your evaluation framework early, make it granular, and design it to isolate variables. Skip this, and you'll spend more time debugging than building." With such a framework, underperformance can be traced to a specific prompt, a context issue or a retrieval gap instead of an aggregate score. Hannah Glaser, Applied AI Applications Manager, advises teams to start by asking whether they are giving the model what it needs to reason or asking it to figure things out from whatever is available.